A reviewer using Anthropic's Prior Authorization Review Skill gets three possible answers to the question "Accept this recommendation as the final decision? (Yes/No/Override)". Choosing Override changes the recommendation, No leaves for the menu, and Yes carries the recommendation forward. Before posing the question, Claude is instructed to display the APPROVE/DENY/PEND recommendation alongside its rationale, confidence percentage, policy ID and title, criteria met count and documentation gaps count. This checkpoint is Step 2 of the skill's Decision & Notification subskill.